`matter-briefing`, a litigation-legal skill in Anthropic's claude-for-legal repository, contains a conflicts gate that the skill describes as "unbypassable." Before any briefing, Claude is told to look for the matter's slug, its identifier, in the matter log `_log.yaml`. If the matter isn't listed, the instruction is to refuse and route the user to `/litigation-legal:matter-intake`, so that the conflicts check runs and the matter workspace is set up. The scripted refusal ends: "I won't build a briefing on a matter that hasn't been intaken — the conflicts check is the gate."